**Creating `/etc/agent-proxy/agent-proxy-key`**

`/etc/agent-proxy/agent-proxy-key` is the file that holds the Agent Proxy key for Claude Code's self-hosted Agent Proxy (public beta), at the path that the systemd unit names. Create it empty on the proxy's VM before issuing the key, with mode 600 and `agent-proxy` as owner and group:

```bash
sudo install -m 600 -o agent-proxy -g agent-proxy /dev/null /etc/agent-proxy/agent-proxy-key
```

Skip this command when you are replacing a key, because it empties a file that already exists.